**Access request template: a key for managing Claude Tag Bundle plugins**

Fill in this request when an automation needs to control which plugins Claude loads in Slack. Those plugins are loaded by a Claude Tag Bundle, which gives Claude tools in the Slack channels and workspaces it's attached to.

*Eligibility.* Confirm that the organization is on Claude Enterprise, because no other organization can use the Claude Tag API. The API is in beta, and its beta header is `experimental-claude-tag-2026-10-21`. Confirm also that the Claude Tag API prerequisites are met.

*Purpose.* State which job the automation does. Bundle plugin management fits these:

- keeping the plugin list for Slack under version control
- handing a team a plugin from a pipeline
- making a plugin stop loading in Slack

If the job is to upload a plugin or edit what it contains, it belongs to the Plugins API, which is separate.

*Credential.* Request an Enterprise Admin API key and supply it through the `ANTHROPIC_API_KEY` environment variable. Justify each scope:

| Scope | Why it's needed |
|---|---|
| `read:claude_tag` | Reading a Bundle's plugins |
| `write:claude_tag` | Changing a Bundle's plugins |
| `read:plugins` | Finding the IDs of the organization's plugins |

The `write:claude_tag` scope alone is enough to add a plugin, and therefore code, to sessions, so name who will hold the key.

*Target.* Record the ID of the Bundle to manage, which starts with `capp_`.

*Plugin publishers.* Say who published the plugins involved. For the organization's own plugins, list plugins with the Plugins API, filter by `owner_type=organization`, and use each result's `id`. That listing won't show plugins published by Anthropic, so their IDs need a different route.